Some customer-owned Amazon S3 buckets for Enterprise Frontier Safeguards (in beta) are refused under **Safety Case and Transcript storage** however often you retry, and updating them with the setup file is the wrong move. Transcripts and Safety Cases need a replacement bucket, chosen under that setting and under **Sealed Safety Data storage** ahead of saving; Claude Platform on AWS customers consult their Anthropic account team first. The affected buckets are those whose IAM roles have fixed names like `anthropic-efs-ingest`.